**Asking for a summary with no further tool calls**

At the end of an order lookup, an application wants Claude to summarize what it found and call nothing else. Leaving the decision to Claude would not rule a call out, and requiring some tool or a named tool would do the opposite of what is wanted. Those three behaviors belong to the `auto`, `any` and `tool` options of the Messages API parameter `tool_choice`. The fourth option, `none`, is the one that fits, because it prevents Claude from calling tools.